A gardening-advice app on App Engine decodes the identity token it just received from Google and finds no service account address in it. The developer had trimmed the request URL down to a single query parameter to make it look tidier.

For Workload Identity Federation, which swaps that Google-signed token for a short-lived Claude API access token, both parameters on the metadata server request do something:

```text
?audience=https://api.anthropic.com&format=full
```

`audience` should be the value that the developer intends to register on the Anthropic side, here `https://api.anthropic.com`. `format=full` makes the response carry the `email` claim, the human-readable address of the Google service account. The Anthropic federation rule, which decides which tokens are accepted, should match on `email` together with `sub`, the account's numeric unique ID. Restoring `format=full` puts the missing address back in the token.